The wrapper `JsonField<T>` stands in for a plain `T` wherever the Anthropic Java SDK represents a field. It enables three things. Undocumented Claude API functionality can be used. A response can be validated lazily against the shape that the SDK expects. An absent value can be represented separately from a value that was explicitly set to null.